For API developers with bigger jobs to hand to an agent, Anthropic moved two Claude Managed Agents capabilities into public beta on May 6, 2026. One splits a job among specialist agents under a lead agent and is called multiagent orchestration. The other grades an agent's output against a written rubric and is called outcomes. The standard beta header, `managed-agents-2026-04-01`, covers both of them.